After a reorganization, Sofia's GitLab project moved to a new address, while her months-old clone still points at the old one. Her request to open a merge request now ends in a complaint about reaching the server.

On GitLab, Bitbucket, or Azure DevOps, Claude Code's `/ship` command, which opens a merge request or pull request, can print `Couldn't reach` or `didn't answer, or it has no branches yet`. One cause is that the host redirects the remote's address. Sofia tests for that in her shell:

```
git ls-remote <remote>
```

If the output shows `warning: redirecting to` and an address, she runs `git remote set-url <remote>` with that address, then runs `/ship` again. If no such warning appears, she follows any steps in the message or pushes the branch herself.